An implicit disabling finding in the Configuration Interaction Audit, stage 3 of the Claude Security plugin's attack-surface-analysis skill for Claude Code, concerns options that together stop, trivialize or bypass a security-relevant feature. It requires a minimal disabling set of size two or more, which means no single option's value alone produces the effect. An undocumented disable caused by just one option falls outside the audit's scope, though Claude flags it to the user as a byproduct.